**Q: Our team keeps arguing about how KPIs are calculated, so I'm curious: how does data-context-extractor want a metric written down in a generated skill?**

With five fields. The data-context-extractor skill in the data plugin of Anthropic's anthropics/knowledge-work-plugins repository builds company-specific data analysis skills, and its Reference File Standards say metrics documentation should include the following:

- **Metric Name**: a human-readable name
- **Definition**: a plain English explanation
- **Formula**: the exact calculation, with column references
- **Source Table(s)**: where the data comes from
- **Caveats**: edge cases, exclusions and gotchas

Definition and Formula are separate fields, so each metric gets both a plain English explanation and an exact calculation that refers to columns.